**When a plugin change takes effect in Claude Code**

A plugin change stopped needing a follow-up step as of Claude Code 2.1.268, released September 10, 2026. In VS Code, sessions that were already open picked up an install, enable, disable or uninstall with no restart when the change was made in the Manage plugins dialog. For installing, enabling or disabling through the slash command, closing the menu was enough and the extra `/reload-plugins` run could be skipped; that menu is `/plugin`.